"Confirm subscription" is the last thing an Owner or Primary Owner clicks when changing a Claude Team plan from monthly to annual billing. It is clicked on the confirmation screen, which displays the total cost of the upgrade. Once it has been clicked, the new annual Team plan starts immediately.